Four choices are put to the user once a brand discovery report has been presented. The user can move straight to generating guidelines, deal with the open questions beforehand, keep the report by saving it, or widen the search. Offering this set of next steps is an instruction to Claude in the `discover-brand` skill, part of Tribe AI's Brand Voice plugin for Claude Cowork.